**Q: Agent SDK run failed with `server_error`, but the text is about an OAuth token. Shouldn't login trouble be `authentication_failed`?**

Not in this case. When another Claude Code process on the machine holds the shared login refresh lock, or exited and left it behind, the structured error code in the Agent SDK and in non-interactive mode (`-p`) is `server_error`. The message reads:

```text
Failed to refresh OAuth token: another Claude Code process is refreshing it or exited mid-refresh. This is usually transient; retry in a minute, and if it persists close other Claude Code processes or sign in again
```

Your saved claude.ai login wasn't rejected; its renewal was blocked. By contrast, a login whose refresh token was rejected carries `authentication_failed`.